**Q: I call the Claude API over raw HTTP, no SDK. Does that mean I have to build my own summarizer to keep a very long chat going?**

Not necessarily, because summarization can happen on the server. On February 5, 2026, Anthropic launched the compaction API, which provides server-side context summarization for effectively infinite conversations. Two conditions applied at launch: the compaction API was in beta, and it was available on Claude Opus 4.6. Don't confuse it with client-side compaction, a separate feature added to the Python and TypeScript SDKs on November 24, 2025, which summarizes context when you use `tool_runner`. Without an SDK, the server-side compaction API is the one that matches your setup.